A networking specialist wants to give the layer that carries requests in Anthropic's Rust client library a new ability. His plan is to add a method to an interface that users of the library implement in their own code.

The CLAUDE.md of anthropics/anthropic-sdk-rust limits how such an interface, a trait that callers implement, may grow. In the `anthropic` crate, this kind of trait gains only methods with a default body that is safe to fall back on. The reason is that existing wrappers do not forward new methods, so the default body is what a wrapped implementation falls back on.

For his case there is a more specific rule: a new transport capability goes through `send`. He routes the ability through `send` rather than adding a separate trait method for it.